**Q: How many gateways can we add in Claude Tag? I assumed five gateways plus five authorization servers.**

The limit is shared, not separate. Federated agent access in Claude Tag allows 5 registered addresses per organization, and that number counts gateways and authorization-server audience addresses together. An organization that has registered two authorization-server audience addresses, for example, has room for three gateways, and one that has registered five gateways has no room left for an audience address. Since the limit is per organization, plan the addresses across all your teams and Slack channels.